**The `line[12:-13]` slice in `parse_tasks()`**

`parse_tasks()`, the Python function that converts the orchestrator's XML into task dictionaries in the Claude Cookbook orchestrator-workers recipe, removes the description tags by slicing each line.

```python
elif line.startswith("<description>"):
    current_task["description"] = line[12:-13].strip()
```

The opening tag `<description>` is 13 characters long and the closing tag `</description>` is 14, so the slice leaves one character of each. As a result, every description in the recipe's sample output begins with a stray `>` and ends with a stray `<`.